The judge prompt is the set of instructions given to an LLM judge, the model that grades outputs in a Claude Platform eval. Two things belong in it. One is a statement that length must not be rewarded for its own sake, since judges that lack this instruction reliably prefer longer answers. The other is a list of specific, checkable properties to assess, which takes the place of the open question "which is better?".